**No need to hold the rollout for IT**

An admin rolling out Claude on a Team or Enterprise plan can send staff invitations and the AI use policy announcement the same day, even if IT hasn't yet touched the domain. The outstanding job is small but not instant: the person who manages the website domain adds a single DNS record, and up to two days can pass before the verified status appears. That job is verifying the organization's email domain, and it can be done later.